Phase C of Task 5 (Report Assembly) in the initiating-coverage skill is the step that adds Financial Analysis, which is Section 3 and pages 18-30 of the final DOCX equity research report. The skill belongs to the equity-research vertical plugin in Anthropic's financial-services GitHub repository. Phase C calls for new writing that interprets quantitative data. Claude is told to read the Excel financial model built in Task 2 with the XLSX skill, let those figures inform the analysis, and turn the Excel data into Word tables with the DOCX skill.